**Q: Can any OAuth client registered with us ask for `ema_issuer:manage`, as long as an admin consents?**

No. This scope powers express admin setup in Enterprise Managed Auth for Claude connectors (Team and Enterprise plans), and it lets the holder turn the feature on and set a workspace's trusted issuer. Your authorization server issues it only to Claude, which means one of these clients:

- the client you registered for Claude
- `https://claude.ai/oauth/mcp-oauth-client-metadata`
- the `/confidential_client` form of that URL, if you list `private_key_jwt`

Match both the client ID and the redirect URI in full. Never grant the scope unasked, even to one of these clients.